PDF conversion, merging, compression, splitting and advanced document processing automation are the five areas named in the summary line of one Claude marketplace plugin. That listing calls the tools for these jobs "scalable" and presents the plugin as an MCP (Model Context Protocol) server for the Avanquest PDF API. The plugin so described is the Avanquest PDF API Extension, which Claude Desktop can use to access those tools.